An intern at a board-game publisher has full access to the Google Cloud project that hosts the rules-explainer bot. She is asked to let the bot sign in to the Claude API with its Google identity, and she wants to know whether her Google access is enough.

It covers only half of what Workload Identity Federation (WIF) requires. The Google half is a project with a workload running on Cloud Run, Cloud Functions, App Engine, Compute Engine or Google Kubernetes Engine (GKE), with a user-managed service account attached rather than the Compute Engine default. The Anthropic half is permission in the Claude Console to create three kinds of resources for the organization: service accounts, federation issuers and federation rules. The issuer entry registers Google as the token signer, and the rule matches token claims and targets an Anthropic service account. She asks for those Console permissions before starting.